**Moving a reasoning setup from one Claude model to another**

A developer who wants Claude to reason before it answers, and who later switches models, cannot assume that the setup behaves as it did before. Each Claude model has its own handling of the configuration values, so a setting chosen for `claude-opus-4-6` needs to be checked again before it is used with `claude-sonnet-5`. The Claude API setting in question is the request field named `thinking`, and its effect comes from the value and the model together.